**How to keep connectors working through a firewall or gateway in Claude Desktop on third-party (3P)**

Claude Desktop on third-party (3P) is the arrangement in which Claude runs through a provider that the organization picks, Amazon Bedrock being one example. Connectors let Claude work in other apps. Anthropic's changelog of December 12, 2026 described two connector tasks for admins of these organizations.

*Task 1: let Microsoft 365 files through.* As of the week of December 7–11, 2026, the firewall allowlist in the Setup window includes the hosts from which the Microsoft 365 connector gets file content.

1. Export the firewall allowlist from the Setup window again.
2. Add the new entries to the organization's firewall or proxy rules.

*Task 2: keep connector sign-in working.* Since December 4, the headers that an admin sets for managed connectors go only to each connector's own address.

1. Check whether a managed connector's sign-in page sits at an address other than the connector's own.
2. Check whether that sign-in page needs the headers.
3. If both are true, apply one of two fixes: move the sign-in page to the connector's address, or exempt it at the organization's gateway.

The first task concerns one connector, Microsoft 365, and the hosts that supply its file content. The second concerns any managed connector whose sign-in page meets both conditions.